**MCP protocol version 2025-11-25 in the Kotlin client**

MCP protocol version 2025-11-25 is the revision of the Model Context Protocol (MCP) spoken by the Kotlin chatbot client in the "Build an MCP client" tutorial. The client uses it because it is the version that the latest stable release of the MCP Kotlin SDK supports. Any server that accepts 2025-11-25 can be reached from this client. A server that accepts only protocol version 2026-07-28 cannot, so the Kotlin client will not connect to it.